A radiology center wants plain-language drafts of scan reports for its patients. The developer has picked Claude in Microsoft Foundry with the Hosted on Azure option and needs to know what has to be in place before real reports, which hold protected health information (PHI), can be sent.

The arrangement for PHI is HIPAA readiness. Claude in Microsoft Foundry is an eligible service when these conditions are met:

1. The center has a Business Associate Agreement (BAA) with Anthropic.
2. The HIPAA configuration is enabled on the Azure subscription. The center requests it through its Anthropic account team.
3. The center has a BAA with Microsoft. This condition applies to deployments hosted on Azure, so it applies here.

HIPAA readiness still has exclusions once all three are met. It doesn't cover Claude Code through Foundry, and the developer should check the other exclusions before sending PHI.